# Four mistaken assumptions about securing an MCP tunnel install

Each belief below concerns the Kubernetes deployment of a Claude Enterprise MCP tunnel, and each is false.

**"A missing digest makes Helm fail safely."** The install command names the chart by version and digest, under a release name that keeps `mcp-tunnel`:

```bash
helm install mcp-tunnel \
  oci://us-docker.pkg.dev/anthropic-public-registry/charts/tunnel:<chart-version>@<chart-digest> \
  -n mcp-tunnel \
  -f values.yaml &&
  kubectl -n mcp-tunnel rollout status deployment/mcp-tunnel
```

Given an empty digest, Helm takes the registry's current chart, so a script that fills in the digest needs its own stop condition.

**"A version in `targetRevision` is as good as a digest."** On Argo CD 3.1 or later, the source uses `repoURL: oci://us-docker.pkg.dev/anthropic-public-registry/charts/tunnel`, `path: .` and `targetRevision: <chart-digest>`. Putting a version there leaves the choice of chart to the registry.

**"Revoking the setup token undoes what it did."** The setup token allows its holder to add or revoke a certificate authority (CA) on the tunnel, and CAs that it added outlive it. For every token, print the CA fingerprint of all the tunnel's installs, stopped ones and neighbors on the same cluster or host included, and have an Owner check them against **Certificates** on the tunnel's page. Added hosts use their first host's CA, and a forward proxy's CA isn't expected in the comparison.

**"Revoking a strange CA closes the matter."** When a listed CA has no known origin, the engineer and an Owner follow the procedure for revoking an unused certificate, whose first check is whether an install still serves it as an old CA. If that check explains nothing, the response for a compromised MCP tunnel applies in addition, whether or not the CA has been revoked.